**Usage for a team whose members keep changing**

Omar, an IT administrator, keeps a hand-edited list of people in the design department so he can total their Claude usage, and the list goes stale whenever someone transfers. The `rbac_group_ids[]` filter on the Claude API's beta endpoint `GET /v1/organizations/analytics/usage` selects usage by RBAC (role-based access control) group. It accepts up to 100 tagged IDs (`rbac_group_...`) or bare group UUIDs:

```
GET /v1/organizations/analytics/usage?starting_at=2026-02-01T00:00:00Z&rbac_group_ids[]=rbac_group_...
```

A row matches when the user belonged to any listed group on the UTC day the usage occurred, so a designer who left mid-month counts only for her days in the group. Usage with no group attribution never matches. The filter can't be combined with grouping by a tag. Omar needs an Admin API key or the `read:analytics` scope; organizations with HIPAA readiness enabled get a 400 error.